**Q: I assumed Git was the only way to exchange files with a session. My input is a spreadsheet, not a repo. We're on Docker Compose with self-hosted Claude Managed Agents.**

Git is one route, and the Files API is another. On both Docker Compose and Kubernetes, self-hosted Claude Managed Agents let you use the Files API to attach files to a session and to download the session's outputs, which suits a standalone spreadsheet.

For source code, attach Git repositories to the session. To get results back, you can also tell the agent to upload the files or to run `git push`. What you can't do is read the sandbox's `/workspace` directory through an API of its own, because none serves it.